**Q: Getting "Claude for Google Workspace needs a Claude account." I already signed in through Amazon Bedrock. Why doesn't that count?**

Claude for Google Workspace, the beta sidebar for Google Docs, Sheets, and Slides, accepts only a Claude account sign-in. API keys and cloud-provider sign-in are not supported. The message appears when you previously signed in to a Claude add-in with an API key, Amazon Bedrock, Google Vertex AI, or a gateway, which matches your Bedrock sign-in.

Sign in with your Claude account instead. If your organization uses SSO (single sign-on) for Claude, that works too. The beta is available on Pro, Max, Ultra, Team, and Enterprise plans. Claude for Microsoft 365 supports third-party inference platforms such as Amazon Bedrock, but the Google Workspace extension does not yet.